Volunteers at an animal shelter write adoption blurbs by hand, and the developer of their PHP site wants Claude Opus 4.6 to draft them through the shelter's AWS account. The Anthropic PHP SDK supports Amazon Bedrock, and one Composer command brings in what the `bedrock-runtime` endpoint needs:

```bash
composer require "anthropic-ai/sdk:<1.0" aws/aws-sdk-php
```

It adds two packages, Anthropic's SDK and `aws/aws-sdk-php`. The `<1.0` constraint holds the Anthropic package on the last major version before API version `2026-10-21`.

Dropping the constraint is risky for this model. The latest SDK version sends `2026-10-21` by default, including through Bedrock, and Claude models numbered 4.6 or lower don't support it there, so requests can return a 400 error. The developer leaves the constraint in place so that a later install doesn't upgrade the SDK.